A flower wholesaler's provisioning script does two things for every new supplier: it stores the supplier's API token for Claude, and then it permits the supplier's host "to be safe." The second step should go.

In Claude Tag, the token is a Bundle credential and the permit is an allow entry. In an environment that Anthropic hosts, a matching credential is enough to let a request through when no block entry matches at the deciding precedence level. Adding an allow entry for the same requests introduces a risk. The request usually still receives the credential, even one from a wider level such as the organization, but in some channels, for example those with channel-only access, it can be sent without it.

Existing duplicates can be removed with `DELETE /domains/{domain_id}` in the Claude Tag API, a beta available only to Claude Enterprise organizations.